**What can differ between Agent SDK sessions without touching the cached system prompt**

Claude Code sends some context to Claude in the conversation and keeps it out of the system prompt. Changes in that context leave the system prompt cache of a Claude Agent SDK session unaffected. One agent can run in a different working directory, on another platform, in another shell or on another OS version, and those environment details won't alter the system prompt. Project instructions travel the same way: the content of CLAUDE.md arrives in the conversation, which is why editing that file doesn't affect the system prompt cache.